Sometimes the role ARN and audience are not precise enough for deciding which AWS workloads reach the Claude API through Workload Identity Federation (WIF). An Anthropic federation rule can then add a `condition` in Common Expression Language (CEL). The STS token offers `principal_id`, `org_id`, `aws_account`, and whatever `request_tags` were passed as values to test. All of them sit inside the token's `https://sts.amazonaws.com/` claim.